Because Claude Haiku 5.5 lacks server-side fallback, handing its refusals to Claude Sonnet 5.5 takes application code. The code must send one request to each model in turn, quit on a non-refusal, and quit on the `reasoning_extraction` category, where the prompt itself has to change. With the Anthropic Python SDK and the Claude API:

```python
client = anthropic.Anthropic()

for model in ["claude-haiku-5-5", "claude-sonnet-5-5"]:
    response = client.messages.create(
        model=model,
        max_tokens=1024,
        messages=[{"role": "user", "content": "How do I prevent buffer overflows in C?"}],
    )
    if response.stop_reason != "refusal":
        break
    details = response.stop_details
    if details and details.category == "reasoning_extraction":
        break

print(response.model, response.stop_reason)
```

This pattern is the manual refusal retry.